**Q: Who gets consent, when, and how, under the clinical-trial-protocol skill?**

According to Anthropic's clinical-trial-protocol skill in the anthropics/healthcare repository, the principal investigator (PI) or a qualified, trained designee obtains informed consent. It happens before any study-specific procedures, with adequate time for the participant to review.

The language is the participant's native language, written at an 8th grade reading level and avoiding jargon.

The process itself has several parts: a verbal explanation, a written informed consent form (ICF), time to review it (at least 24 hours if possible), answers to the participant's questions, and an emphasis on voluntary participation and the right to withdraw. These instructions belong to protocol Section 10.1.